When a request URL holds a workspace ID and closes with a Claude API path like `.../invoke/v1/messages`, check its host. If the host is `claude.googleapis.com`, the code is calling Claude Models on Google Cloud (Anthropic managed). Reading the host in existing request URLs is one way to tell this offering apart from Claude Models on Google Cloud (Google managed).